Native-style redirect URIs can run into conflict when an MCP (Model Context Protocol) client registers dynamically with an OpenID Connect (OIDC) authorization server and leaves its application kind unstated, because OIDC then assumes `"web"`. Stating the kind is safe with non-OIDC servers too, since they ignore the value. For this reason MCP revision `2026-07-28`, which also deprecates Dynamic Client Registration, says clients performing it MUST send an appropriate `application_type`.